`user:write:admin` is a Zoom classic OAuth scope whose description reads "View users information and manage users". The classic scopes reference in the Zoom plugin for Claude, part of anthropics/knowledge-work-plugins, gives it 31 associated APIs, exactly the ones listed for `user:write`. Create users, Delete a user, Update a user's password and Revoke a user's SSO token are among them.